The operations team at a parcel-tracking service wants a wall display showing how much of its reserved Claude API throughput is left and when it resets.

Six response headers supply the data. They come back on `service_tier="auto"` requests to a model covered by a Priority Tier commitment, a reserved number of input and output tokens per minute:

```text
anthropic-priority-input-tokens-limit: 10000
anthropic-priority-input-tokens-remaining: 9618
anthropic-priority-input-tokens-reset: 2025-01-12T23:11:59Z
anthropic-priority-output-tokens-limit: 10000
anthropic-priority-output-tokens-remaining: 6000
anthropic-priority-output-tokens-reset: 2025-01-12T23:12:21Z
```

The `limit` and `remaining` headers hold numbers, and the `reset` headers hold timestamps. Input and output each have their own set, so the display needs two gauges, and the reset times can differ as they do above. Service tiers are legacy; this works for organizations with an existing commitment, since new ones cannot be bought.